**Q: I'm new to Claude Code and my project has lots of source files but barely any tests. Does the claude-code-setup plugin have a recommendation for that situation?**

It does. The plugin's claude-automation-recommender skill has a template for a subagent (a specialized Claude instance with its own context window and tools) named test-writer, aimed at generating comprehensive test coverage. Low coverage, detected as few test files relative to source files, is one signal for recommending it. The other two are an existing test suite in `tests/` or `__tests__/`, and a testing framework such as jest, pytest or vitest among the dependencies.

The template's stated value is generating tests that match the project's conventions. It uses sonnet with the tools Read, Write, Grep and Glob.